**I ran `setPublisherModelConfig` once. Is the whole project covered?**

*We use a few Claude models across two Google Cloud endpoints and are about to turn on Enterprise Frontier Safeguards. I took this for a project-wide switch.*

No. Each call turns off Google's data retention and data sharing for a single model. The URL shows the scope:

```
https://HOST/v1beta1/projects/PROJECT_ID/locations/LOCATION/publishers/anthropic/models/MODEL:setPublisherModelConfig
```

For Enterprise Frontier Safeguards (EFS, in beta, which Google Cloud calls Preview), run it for every combination of linked project, model and endpoint where either setting is on. Fill in that endpoint's `HOST` and `LOCATION`, for example `aiplatform.us.rep.googleapis.com` and `us`.

Leave a setting on, and Anthropic can retain that project's requests outside your bucket. Cyber Verification Program users should ask their account team before changing either setting.